A nursing instructor has rough notes on wound care and wants a first version of a class presentation that he can look over and then change. He has added the Cue — Beyond Slides plugin from the Claude marketplace and asks which of its parts does this job.

The part is cue-decks, one of the plugin's two components. According to the plugin's listing, cue-decks creates and revises four kinds of material in cue: animated presentations, pitch decks, workshop slides and print-ready documents. Because it revises as well as creates, it covers both his first version and his later changes.

His case also matches the uses that the listing names for cue-decks. These include a requested cue draft and a presentation built from notes with a private preview, which is what he is after.